A brand consultant has ratings for five parts of a client's generated guidelines and needs one number for her report.

Brand Voice, the Tribe AI plugin for Claude Cowork, computes overall guideline confidence as a weighted average of section scores. Levels convert to numbers: High = 1.0, Medium = 0.6, Low = 0.3. The weights are Voice Attributes 30%, Messaging Framework 25%, Tone Matrix 20%, Terminology 15% and Language Patterns 10%.

The plugin's methodology works an example:

- Voice Attributes: High (1.0 x 0.30 = 0.30)
- Messaging: Medium (0.6 x 0.25 = 0.15)
- Tone: Medium (0.6 x 0.20 = 0.12)
- Terminology: High (1.0 x 0.15 = 0.15)
- Language: Low (0.3 x 0.10 = 0.03)

These sum to 0.75. Voice Attributes carry the largest weight, so their rating moves the total most.